**Hold the spent-token figure steady between compactions**

Most requests in an agent loop simply append content, and the Claude API server counts tokens that are present in the messages. Such requests give the client no reason to adjust its tally of spent tokens. The tally moves only when client code swaps out the history, as when it summarizes earlier messages. This tally feeds `remaining` in `task_budget`, the advisory token allowance in beta (header `task-budgets-2026-03-13`) on models like `claude-opus-5-5`. Lowering `remaining` request by request is the pattern to avoid.